The general counsel of a small game studio does not want a generic list of contract risks. She wants a vendor agreement measured against her own team's positions. In the ip-legal plugin from Anthropic's anthropics/claude-for-legal repository, the ip-clause-review skill does this by reviewing the agreement's IP clauses against the practice profile, a file that the plugin's cold-start interview writes to record a team's enforcement posture, portfolio and approval matrix. The profile is stored at `~/.claude/plugins/config/claude-for-legal/ip-legal/CLAUDE.md`.

The review flags four kinds of problem: assignment gaps, ownership ambiguity, license-scope issues, and IP warranty or indemnity problems. Its output is a memo of per-clause findings, prioritized by risk, with suggested redline language (proposed replacement wording) where appropriate. Not every finding carries a redline. She starts it with `/ip-legal:ip-clause-review` and the agreement, and the memo remains a draft for a lawyer to review and verify.